November 19, 2026 (UTC) is the first day for which distinct connector user counts were corrected in the Claude Enterprise Analytics API; previous days stayed as they were. Figures already pulled from that day on can grow, and a former `null` can become a number. Users had been missed in chats that the session counting change reached, and for most organizations most of them are now counted. The November 23, 2026 fix applied to `managed_auth_distinct_user_count` and `individual_auth_distinct_user_count` in Get Connector Usage.